**Long cache for the chat, short cache for the helpers**

Owen, a freelance web developer, takes long breaks from his main Claude Code conversation, while the subagents he launches finish quickly. He wants an explicit cache lifetime for every request, with different values for the two kinds of work.

One key isn't enough. `promptCacheTtl` governs the prompt cache for the main conversation, and `subagentPromptCacheTtl` covers the requests that `promptCacheTtl` doesn't, such as subagents, workflows, and background requests. Setting both chooses a lifetime for every request Claude Code makes. In `settings.json`:

```json
{
  "promptCacheTtl": "1h",
  "subagentPromptCacheTtl": "5m"
}
```

The main conversation now stays on the one-hour lifetime and subagents stay on five minutes. Cache writes at one hour are billed at a higher rate than writes at five minutes. Both keys need Claude Code v2.1.242 or later.